**Keeping personal preferences and brand knowledge apart**

A retail agent works with two kinds of information. One customer's size and budget belong to that customer alone and grow as the agent learns more. Promotions, sizing guidance and stock notes apply to everyone, and the agent only needs to consult them. Claude Managed Agents handles the split with memory stores, file directories that persist between sessions and are available in public beta. The usual layout attaches a read-write store for the individual customer alongside a read-only catalog store that all sessions have in common.